**`workspaces.list()` omits the default workspace**

`client.beta.organization.workspaces.list()`, an Admin API call in the Anthropic Python SDK (`anthropic>=1.1.0`, admin credential), returns a Claude Console organization's workspaces but not its default workspace. This matters when translating an API key's `scope.workspace_id` into a readable name: an ID that has no match in the list belongs to the default workspace, so the lookup can fall back to `"Default"`.

```python
workspace_names = {w.id: w.name for w in client.beta.organization.workspaces.list(limit=1000)}
for key in client.beta.organization.api_keys.list(status="active", limit=1000):
    if key.scope.type == "workspace":
        where = workspace_names.get(key.scope.workspace_id, "Default")
```